`ReviewExpiryDays`, the parameter for how long review files last, is the single setting that may be changed after an Enterprise Frontier Safeguards (EFS) storage stack is deployed. The bucket configuration, the bucket policy, the KMS key's policy, the IAM roles and their policies must otherwise stay as deployed. Lifecycle rules are checked: a bucket missing a required rule, or carrying an added expiry rule, fails "Test setup" or a later check.